Zero data retention (ZDR) can end up covering all of the end customers in one Google Cloud project when a platform serves them through Claude Models on Google Cloud (Google managed). This can happen after the platform's company accepts ZDR terms. The action behind this project-wide effect is linking the project in Anthropic's Verification Portal, a step required when requests from the project carry user profile IDs that attribute traffic to end customers.